**Q: I'd like to keep a big encoded blob out of my Terraform config. As I understand it, an `anthropic_beta_deployment` can point at an image I already uploaded, or at a web address. Is that right?**

Yes, both options exist. In the Anthropic Terraform provider, an image block in an initial user message has a `source`, and two of its forms refer to the image instead of embedding it. With `source.file`, you set `file_id` to the ID of a previously uploaded file. With `source.url`, you set `url` to the URL of the image to fetch. The third form, `base64`, is the one that carries encoded data inline.

```terraform
content = [
  { image = { source = { file = { file_id = var.image_file_id } } } },
  { image = { source = { url = { url = var.image_url } } } },
]
```